**I need to mock the event stream for a budget pause in tests. What sequence should the mock replay?**

For a Claude Managed Agents (beta) session that reaches its budget, replay these in order:

1. `session.thread_status_idle` with a `stop_reason` of `budget_reached`, as each thread pauses.
2. `session.usage`, carrying cumulative usage and list cost (spend at public list rates).
3. `session.status_idle` with a `stop_reason` of `budget_reached`.

Keep items 2 and 3 adjacent, since the usage event always comes immediately before that idle event. If workflow runs are open, each one that isn't already idle also gets a `workflow_run.status_idle` event. Add a case where a thread reports `end_turn`, which happens when its final request both crosses the cap and completes its turn.